A workplace administrator had set an organization rule for how Claude may use the browser, and wondered whether it reached staff who work in the Claude desktop app's Code tab. A QA tester there regularly asks Claude to click through a staging site. The relevant control is the organization's Claude in Chrome policy. Claude Code 2.1.321 (November 9, 2026) changed Claude in Chrome tools that are provided by an app running Claude Code so that they follow that policy. The Claude desktop app's Code tab was the example given for such an app. From that version, the tester's Claude in Chrome tools in the Code tab are subject to what the organization's policy says. If those tools behave differently after the update, the Claude in Chrome policy is the place for the administrator to look.